**`organization_id`: when it is required and when it is restricted**

The `organization_id` query parameter of List Plugin Marketplaces (`GET /v1/organizations/plugin_marketplaces`, Claude API, Claude Enterprise only) is normally optional, but it is mandatory on every request from a key that has no organization of its own. It is also restricted. Only a `read:org_audit` or `read:compliance_org_data` key created for all of a parent's linked organizations can point it at a child organization. Every other key may supply just its own organization's ID, and naming a different organization returns a 404.